**Default retries in the Anthropic Python SDK**

Automatic retry is on by default in the Anthropic Python SDK, the `anthropic` package for calling the Claude API. When a request fails with a retryable error, the SDK sends it again up to two times, which makes three attempts in all. The retryable errors are connection errors, timeouts, 408 Request Timeout, 409 Conflict, 429 Too Many Requests, and 5xx server errors.